`$POSTGRES_DB` and `$POSTGRES_USER` are set by the `postgres` container, so the Docker Compose swap command for a self-hosted Claude Managed Agents restore uses them as written. The command renames the current database to `${POSTGRES_DB}_upgraded` and then renames `${POSTGRES_DB}_restored` to `$POSTGRES_DB`:

```bash
docker compose exec -T postgres sh -c 'psql -U "$POSTGRES_USER" -d postgres \
    -c "ALTER DATABASE $POSTGRES_DB RENAME TO ${POSTGRES_DB}_upgraded" \
    -c "ALTER DATABASE ${POSTGRES_DB}_restored RENAME TO $POSTGRES_DB"'
```

Both statements run through `psql` against the `postgres` database.